**A spend limit change that fails without explanation**

Some failures to change a spend limit in Claude Code, a dropped connection for instance, arrive with no reason from the server. Such a failure may be temporary, so trying again is the first step. Claude Code reports it with the generic text `Could not update your spend limit`, which versions before v2.1.216 displayed for all failures. If the action was removing the limit, v2.1.327 and later begin the message with `Could not remove your spend limit`.